A developer at a regional bike-share operator has finished planning a new vendor connection in the browser. Now she wants an AI assistant working in her terminal, inside the project folder, and needs to know what to type.

Anthropic's article "How to integrate APIs seamlessly" (October 27, 2025) gives the setup for Claude Code, its agentic terminal tool, as two commands. The first installs it:

```
npm install -g @anthropic-ai/claude-code
```

The second launches it and is run inside the project:

```
claude
```

From there she can start on the integration. The article says Claude Code analyzes the entire codebase, implements authentication flows and helps users ship production-ready clients. It recommends this step when an integration spans multiple services or requires comprehensive error handling across the codebase.